**Q: Once an Agent Skill ships, is maintenance a whole different process from how I built it?**

No, the hierarchical pattern used to create a Skill carries on when you improve it. You rotate among three activities. One is working with Claude A, the Claude instance that serves as the expert and helps refine the instructions. Another is testing with Claude B, the instance that has the Skill loaded and performs real work with it. The third is observing Claude B, noting where it succeeds, struggles or makes unexpected choices, and carrying those insights back to Claude A. After applying Claude A's refinements, you test with Claude B again, and you keep this observe-refine-test cycle going as new scenarios turn up.